An invoice processing service runs on Claude Sonnet 5.6. Its dashboard shows no exceptions and every bulk job is marked successful, yet a few invoices have no usable data and were still charged for.

The service uses structured outputs on the Claude API, which hold the response to a JSON schema. On Claude Opus 5.6 and Claude Sonnet 5.6, when the output never matches the schema, the result is a billed HTTP 200 with `stop_reason: "schema_enforcement_failed"`. In the Batches API, that request is reported as `succeeded`.

The SDKs don't retry this response, and they don't raise an API error for it. Exception handlers and batch status therefore miss it. The service has to inspect `stop_reason` on each response, batch results included, and handle the value `"schema_enforcement_failed"` in its own code.